# Plan review: a draft for moving to unified Claude

An admin drafted the following plan for moving an organization to unified Claude, the combined chat and Cowork experience, and asked a colleague to compare it with the four stages that Claude Academy describes.

**Draft plan**

1. Read what changes for members and forward it to IT, security and procurement.
2. Agree on settings and start a pilot.
3. Ask the security reviewer to take a look at some point.
4. Open it up to everyone.

**Reviewer's comments**

*Order.* The stages run as follows: understand the change, review security, set up and pilot, roll out to everyone. Items 2 and 3 of the draft are the wrong way round, because "Set up and pilot" belongs after the security review and before the full rollout.

*Item 2.* Settings are only one of the two things to agree in "Set up and pilot." Spend is the other, so add it. Once both are agreed, start small.

*Item 3.* "At some point" leaves out half of the "Review security" stage. The reviewer should be sent the guide, and you should agree a decision date.

*Item 4.* The last stage, "Roll out to everyone," has two actions that the draft omits. People need to be told what changes, and they need to be given a first task.

**Revised plan:** keep item 1, send the guide and agree the decision date, agree settings and spend and start small, then tell everyone what changes and hand them a first task.